# Troubleshooting: Claude for Excel does not run, or will not work with a workbook

Claude for Excel is the add-in that brings Claude into Excel for Pro, Max, Team, and Enterprise plans. When it is unusable, check the Excel version first, and then check whether a sensitivity label is involved.

**The add-in does not run in Excel 2016 or Excel 2019.** Perpetual and volume licenses of these two versions are unsupported. Use Excel on the web, Excel on Windows with a Microsoft 365 subscription (build 16.0.13127.20296 or later), or Excel on Mac (version 16.46 or later, build 21011600 or later, on macOS 13.3 or later).

**The add-in does not run on a tablet or phone.** Excel on Android is unsupported. Excel on iPad is unsupported too: the add-in requires SharedRuntime support from Excel, and iPad does not provide it.

**The add-in does not run although you have Microsoft 365.** A subscription alone is not enough. Older builds of Microsoft 365 Excel that fall below the SharedRuntime threshold cannot run the add-in, so compare your build with the supported builds above.

**The add-in runs, but Claude does not work with one workbook.** On an Enterprise plan, your organization can block Microsoft Purview sensitivity labels in Claude. With blocking on, there are two possible causes:

* The workbook carries a label that the organization has blocked.
* Claude cannot read the workbook's label, in which case it also does not work with the workbook.

**An attached file is not uploaded.** The same Enterprise feature covers attachments. While blocking is on, Claude does not upload an attached file that has a blocked label.